How much should Claude think before it answers? A Messages API caller has four ways to respond, each a `type` value in the `thinking` field of `messages/create`. Leaving the judgment to Claude is `"adaptive"`. Removing thinking altogether is `"disabled"`. Dropping only the up-front thinking, while progress updates still return with text, is `"between_tools"`, which Claude Sonnet 5.5 alone supports. Setting a token budget is `"enabled"`, the extended thinking mode, which is deprecated. No model takes all four values.

```json
{"type": "adaptive"}
```